Dev uses a Mac at home and a Windows machine at the office. On either one, he wants a quick way to ask Claude something in passing while a larger job is underway, including when the job runs on a remote server.

The Code tab of Claude Desktop offers a side chat: a question about the current session, with answers that aren't added to the main conversation automatically. The keyboard shortcut differs by platform. On macOS, Dev presses **Cmd+;**, and on Windows he presses **Ctrl+;**. If he'd rather not remember either, he can type this in the prompt box:

```
/btw
```

The place where the session runs is no obstacle, since side chats work in local, SSH, WSL, and cloud sessions. When he has his answer, he closes the side chat and returns to the main session.